**Secret manager support in self-hosted Claude Managed Agents**

A secret manager is one of the optional features that only a self-hosted Claude Managed Agents server has. When you use it, the secrets of new vault credentials are stored in your own secret manager instead of in the server's database. The storage change is defined for newly created credentials.